Around March, everyone on League's team had become a manager of agents, well ahead of a mid-year target announced at the company conference in January. Both the target and the report of beating it come from Dan Galperin, CEO of the healthcare software company. Speaking to Anthropic, he described what was released in December, the month of Opus 4.5, as a massive step function in creating and solving problems agentically.